The data-visualization skill in Anthropic's Data Analyst plugin (anthropics/knowledge-work-plugins) treats two kinds of composition separately. For part-to-whole composition its best chart is a stacked bar chart, and it lists a treemap for hierarchical data and a waffle chart as alternatives. When composition changes over time, the skill recommends a stacked area chart instead, and suggests a 100% stacked bar when the focus is on proportion.